Claude Data, which builds dashboards and other formats from a company's connected data, has different defaults on Team and Enterprise plans. On Team plans, Claude Data is on by default, and so are its two beta features, certified queries and live sharing. On Enterprise plans, Claude Data turns on by default on November 20, 2026, unless an owner has already saved a setting, and both beta features are off by default.